**Q: My understanding is that when a vendor term is a critical problem and our playbook has no fallback, /vendor-ai-review escalates instead of drafting language. Is that how it works?**

That is right. In the report from the `/vendor-ai-review` skill (ai-governance-legal plugin, Anthropic's claude-for-legal repository), the Recommended redlines section holds consolidated draft redlines to be reviewed with counsel before they go out externally. Critical issues with no fallback are flagged for escalation and get no proposed language. The "If they won't move" section then covers each 🔴 (critical) and 🟠 (significant) issue. It gives the fallback from the plugin's CLAUDE.md playbook or the words "escalate — outside fallback", along with routing per the escalation table.